**Where risk detection settings errors show up on a self-hosted server**

An operator who suspects a bad setting behind a risk detection problem on a self-hosted Claude Managed Agents server should read the server log, where settings errors appear as messages. Each fix is followed by a server restart. The log is read as follows, first on Docker Compose and then on Kubernetes:

```bash
docker compose logs migrate cma-server
```

```bash
kubectl -n cma-server logs -l anthropic.com/role=server --tail=-1 --prefix
```

For the mail-related messages in particular, running the `check-mail` command surfaces them as well.